Employees submit expenses, managers approve them, finance teams audit them, and the overall process gets optimized. Each of these touchpoints was reexamined, said Engineering Manager Tim Foster, who described spending several months "fundamentally reimagining the entire spend management stack." He was speaking in an Anthropic case study about Brex, which chose to rebuild its platform with AI at the core rather than simply add AI features to existing workflows.